**Q: Several of our members turned on the mode that puts Cowork's features inside claude.ai chat. I assume the beta Analytics API still counts their activity under `chat` and `cowork`, right?**

No, it moves to a different value. That mode is called Chat and Cowork unified, and in the beta Analytics API's `BetaAnalyticsProductFilter` it appears as `chat_cowork_unified`. When a member has it turned on, both their chat usage and their Cowork usage are reported under `chat_cowork_unified` instead of `chat` or `cowork`. A report filtered to `chat` alone will therefore leave that member's chat usage out.

One condition applies: `chat_cowork_unified` is accepted as a filter only where Chat and Cowork unified is available.